**Q: Zoom Phone monitoring groups: scopes for create, update, delete?**

Three different granular OAuth scopes apply, all on the `monitoring_group` resource, according to the granular scopes reference in the Zoom plugin for Claude (anthropics/knowledge-work-plugins). Creation uses the `write` action, changes use `update`, and removal of the group uses `delete`:

```
Create a monitoring group   phone:write:monitoring_group:admin
Update a monitoring group   phone:update:monitoring_group:admin
Delete a monitoring group   phone:delete:monitoring_group:admin
```

Every one of the three endpoints is also listed with a `:master` variant: `phone:write:monitoring_group:master`, `phone:update:monitoring_group:master` and `phone:delete:monitoring_group:master`. Note that `write` and `update` are separate actions here, so the create endpoint and the update endpoint are listed under different scopes.